**Matching Claude for Microsoft 365 assignment to configuration**

A user who receives the Claude for Microsoft 365 add-in without having been configured opens it with no configuration. For that reason, an admin who wrote per-user attributes assigns the add-in in the Microsoft 365 Admin Center to precisely those people, through "Specific users/groups". Where one configuration applies to everybody, the right selection is "Entire organization". Neither selection restricts access to the AWS role on the Bedrock direct path, in which the add-in calls Amazon Bedrock directly, so limiting who can assume that role is a separate step.